At a media group that runs Slack Enterprise Grid, a collaboration-tools admin wants to match a channel shown in Terraform to the IDs that Slack itself uses. The group manages its setup with the Anthropic Terraform provider, now in public beta, through the `anthropic_beta_claude_tag_slack_workspace` resource. That resource covers a Slack workspace connected by the organization itself or through its Grid.

He finds the IDs in `sources.reply_mode.slack_grid_channel`, whose read-only `slack` attribute holds Slack's own identifiers for the channel under another workspace. It has two read-only String fields. `channel_id` is Slack's identifier for the channel and starts with `C` or `G`, as in `C0456EFGH`. `workspace_id` is Slack's identifier for the workspace the channel is in and starts with `T`, as in `T0123ABCD`. Together they tell him the channel and its workspace in Slack's terms.